**The workspace list of a telemetry destination in the Claude API**

Among the organization endpoints of the Claude API, a telemetry destination carries a workspace list. Three operations manage that list: one lists the workspaces on it, one adds a single workspace, and one removes a single workspace. All three live under the same base path:

```
/v1/organizations/telemetry_destinations/{destination_id}/workspaces
```

The `{destination_id}` placeholder in that path identifies the telemetry destination whose list is being read or changed.

Reading the list uses the base path as it stands. The List Telemetry Destination Workspaces endpoint is a `GET` request, and it returns the workspaces on the destination's workspace list with the newest entry first.

```
GET /v1/organizations/telemetry_destinations/{destination_id}/workspaces
```

Putting a workspace on the list needs one more path segment. The Add a Telemetry Destination Workspace endpoint is a `POST` request that appends `{workspace_id}` to the base path, so the path names both the destination and the workspace. Each call adds one workspace to that destination's list.

```
POST /v1/organizations/telemetry_destinations/{destination_id}/workspaces/{workspace_id}
```

The two requests differ in scope. The `GET` request addresses the list as a whole and carries only the destination's identifier in its path, while the `POST` request addresses one workspace and carries two identifiers.